Diego maintains a pipeline that produces financial report drafts through Claude API sessions. The review step should begin once a session's result has finished being assessed, but his code just sleeps for ten minutes and hopes that is enough.

A beta webhook event in the Claude API marks that moment: the end of a session's outcome evaluation. The event data type is `BetaWebhookSessionOutcomeEvaluationEndedEventData`, with `type: "session.outcome_evaluation_ended"`. It carries `session_id`, `organization_id`, `workspace_id` and `id`, all strings.

In Python, with `data` holding the parsed event data object and `start_review` being Diego's own function:

```python
if data["type"] == "session.outcome_evaluation_ended":
    start_review(data["session_id"])
```

He uses `session_id` because `id` is deprecated in favour of the field named for the event's resource. No score or verdict appears among the fields of this type.